**I'm writing up a few speed tweaks for our Claude API integration, and I haven't run them through our eval yet. I wanted to head the list "safe, free wins". My teammate objected. What should I call them?**

Your teammate has a point. Until an eval has checked a Claude API latency change, the strongest accurate wording is "least likely to change the answers". "Free" and "safe" both claim something you haven't tested, and the absence of extra spend says nothing about output quality.

Put the confirming check next to the label. For example: "Shorter prompt: least likely to change the answers. To confirm, run the current setup and the changed one on the same eval tasks in the same run, and compare quality and wait."